Monitoring Claude activity does not require leaving existing security tools, because security and compliance platforms have built integrations on the Claude Compliance API, which serves Claude Enterprise plans and Claude Platform customers. Once a Claude Enterprise instance is connected, its activity flows into the dashboards and workflows that the team uses for other applications. The list of available integrations is long and includes Willow, WithWings, Wiz, Zenity, and Zscaler.